Code that builds a footnote list from the citations in an agent's output will find nothing to collect when search results go through Claude's Managed Agents. The cause isn't a wrong setting on the `search_result` blocks that carried the retrieved text. With `citations.enabled` at `true` on each block, the outcome is the same, because `agent.message` events don't include citations.